Keeping a spreadsheet, slide deck, or document that Claude generated means saving it from the chat while it remains available there. For an Enterprise organization using the Compliance API, retrieval through that API may be possible as well. What won't deliver these files is the organization data export run by a Team or Enterprise Primary Owner: Word, Excel, PowerPoint, and PDF files created by Claude are excluded from it.